# API keys and external keys in the Anthropic Go SDK

The Anthropic Go SDK (anthropic-sdk-go) keeps two key-related services under its beta organization namespace. Their names are similar, but their method sets and return types differ.

`client.Beta.Organization.APIKeys` handles an organization's API keys, and it is the smaller of the two. It offers exactly three methods: `Get`, `Update` and `List`. `Get` needs only a context and the key's ID, and it sends GET /v1/organizations/api_keys/{api_key_id}. `Update` adds an `anthropic.BetaOrganizationAPIKeyUpdateParams` value as a third argument and sends POST to that same path. Both calls hand back `(*anthropic.BetaAPIKey, error)`.

```go
key, err := client.Beta.Organization.APIKeys.Get(ctx, apiKeyID)

var body anthropic.BetaOrganizationAPIKeyUpdateParams
key, err = client.Beta.Organization.APIKeys.Update(ctx, apiKeyID, body)
```

The third method, `List`, accepts `anthropic.BetaOrganizationAPIKeyListParams` and sends GET /v1/organizations/api_keys. Its result has the type `*pagination.Page[anthropic.BetaAPIKey]`. That type deserves attention, because the neighboring beta services use a different wrapper. Listing external keys, federation issuers, federation rules or the workspaces of a federation rule yields a `*pagination.PageCursor[...]` value instead.

`client.Beta.Organization.ExternalKeys` handles an organization's external keys and has twice as many methods: `New`, `Get`, `Update`, `List`, `Delete` and `Validate`. Every one of them works under the path /v1/organizations/external_keys.

Comparing the two lists shows where they overlap. `Get`, `Update` and `List` exist on both beta services, while `New`, `Delete` and `Validate` appear on `ExternalKeys` and are absent from `APIKeys`.